**I keep my cloud environment's setup script in a file on my laptop. Do I really have to paste it into the Claude Code settings by hand?**

Not since Claude Code 2.1.310, which added a Choose file button for cloud sessions. The button loads a cloud environment's setup script from a file.

Two related changes shipped in that release. The session start checklist began showing the setup script's output in a scrolling box. The cloud environment dialog also changed: network access, setup script and environment variables now open from rows, where the dialog previously listed every editor at once.